A developer drives Claude Code in non-interactive mode over several turns. A plugin installs in the background partway through, and later turns carry on as though it weren't there. His workaround has been to end the run and start a fresh one.

Claude Code can pick up the change itself. Setting `CLAUDE_CODE_ENABLE_BACKGROUND_PLUGIN_REFRESH` to `1` makes it refresh plugin state at turn boundaries in non-interactive mode once a background install has completed:

```bash
export CLAUDE_CODE_ENABLE_BACKGROUND_PLUGIN_REFRESH=1
```

The option is off by default for a reason he should weigh. The refresh alters the system prompt in the middle of the session, and that invalidates prompt caching for the turn in which it happens. He accepts the lost cache on that one turn in exchange for not restarting the run.